api-doc is an example custom Claude Code skill in the claude-automation-recommender skills reference (claude-code-setup plugin) that shows how to bundle a template. It takes the endpoint through `$ARGUMENTS` and links to `openapi-template.yaml`, stored beside `SKILL.md` in `.claude/skills/api-doc/`:

```yaml
---
name: api-doc
description: Generate OpenAPI documentation for an endpoint. Use when documenting API routes.
---

Generate OpenAPI documentation for the endpoint at $ARGUMENTS.

Use the template in [openapi-template.yaml](openapi-template.yaml) as the structure.

1. Read the endpoint code
2. Extract path, method, parameters, request/response schemas
3. Fill in the template with actual values
4. Output the completed YAML
```